**Web search in Chat (Claude Desktop on 3P)**

Web search is one of the capabilities that a Chat conversation can reach in Claude Desktop on third-party (3P). Its options are the same ones that tasks and Code sessions have. Its approval rules match those of tasks. The capability depends on your inference provider, meaning the provider that Chat conversations run against, or on a search server that has been configured.